SEP-1850, titled "PR-Based SEP Workflow", is a Process-type SEP, one of the numbered proposals of the Model Context Protocol (MCP). It was created on 2025-11-20 and accepted on 2025-11-28, when a vote held in Discord came out at 8 Yes, 0 No and 0 Absent. Its status is Final, and it is preserved as a historical record of the design as accepted. Protocol changes made after finalization do not appear in it, so the current MCP specification and its changelog give the authoritative requirements.